**Retrieval as a search problem in RAG with Claude**

Retrieval-augmented generation (RAG) is a way to answer questions about a document by placing selected pieces of it in the prompt. The document is first split into text chunks. Once the chunks exist, the pipeline has to work out which of them are most relevant to what the user asked. This step is a search problem: the system looks through all the chunks, identifies the ones that relate to the question, and puts those into the prompt for Claude together with the question itself.

Most RAG pipelines solve this step with semantic search. It relies on text embeddings. A text embedding represents the meaning of a piece of text as numbers, which turns words and sentences into a format that a computer can work with mathematically. The user's question gets an embedding and so does every chunk, so the search operates on the actual meaning of both.

Traditional keyword-based search depends on matching words, and matching words can mislead. Take the question "How many bugs did engineers fix this year?" and a report with two chunks. One chunk is about medicine and happens to contain the word "bug". The other is about software engineering and uses the wording "infection vectors". On wording alone, the medical chunk looks like the match. Semantic search is meant for this kind of case, because it can find content that is conceptually related to the question even when the exact words differ.